**Q: I think Zoom's GraphQL beta lets me create and edit users, not just look them up. Is that so, and what does the input look like?**

Yes. The GraphQL examples in the partner-built Zoom plugin, from Anthropic's knowledge-work-plugins repository, create a user with the mutation `createUser(input: $input)`, where `$input` is of type `UserCreateInput!`:

```graphql
mutation CreateUser($input: UserCreateInput!) {
  createUser(input: $input) { id email firstName lastName type }
}
```

The sample input sets `action` to `"CUST_CREATE"` and supplies a `userInfo` object:

```json
{
  "input": {
    "action": "CUST_CREATE",
    "userInfo": {
      "email": "newuser@example.com",
      "firstName": "John",
      "lastName": "Doe",
      "type": "BASIC"
    }
  }
}
```

Editing uses `updateUser(id: $userId, input: $input)`, with `$input` of type `UserUpdateInput!`; the sample changes `firstName` and `department`.